Bring Your Own PIN (BYOP) is a Zoom Cobrowse SDK feature that lets a developer use their own PIN system instead of Zoom-generated PINs. The features reference in the partner-built Zoom plugin for Claude configures it in the `ZoomCobrowse` constructor through a `byop` object with two fields, `enabled` and `pin`. The string `'YOUR_CUSTOM_PIN'` is a placeholder that the developer replaces with the custom PIN.

```javascript
const cobrowse = new ZoomCobrowse({
  sdkKey: SDK_KEY,
  token: token,
  byop: {
    enabled: true,
    pin: 'YOUR_CUSTOM_PIN'
  }
});
```